Two habits slow down a film studio's asset assistant. It checks every storage server even after finding a working one, and it spends a model turn deciding how to open each file.

Programmatic tool calling on the Claude API moves such decisions into Python that Claude writes and runs in a code execution container. It requires code execution tool version `code_execution_20260120` or later and a supported model such as `claude-opus-5-6`. A loop can stop at the first success and skip the remaining checks:

```python
for endpoint in ["us-east", "eu-west", "apac"]:
    status = await check_health({"endpoint": endpoint})
    if status == "healthy":
        break
```

One tool's result can also select the next tool:

```python
file_info = json.loads(await get_file_info({"path": path}))
if file_info["size"] < 10000:
    content = await read_full_file({"path": path})
else:
    content = await read_file_summary({"path": path})
```

The developer enables each tool by listing `code_execution_20260120` in its `allowed_callers`.